**Three groups of organization webhook events, side by side**

Some events concern a whole Claude API organization, for example an encryption key that no longer works. Anthropic sends these to organization webhook endpoints, URLs that you register. The feature is in beta under the header `webhooks-2026-10-07`. You pick what an endpoint receives by listing event types in `enabled_events` when you create or update it.

| Group | Bad news | Good news |
| --- | --- | --- |
| Encryption key | Your key management service (KMS) keeps refusing a customer-managed encryption key | The key works again |
| Customer-owned storage | A bucket fails Anthropic's daily check | The bucket passes again |
| User profile | Anthropic restricts or bans a user profile | The restriction or ban ends |

These three groups aren't the complete set of values that `enabled_events` accepts.

The user profile group needs the most care. A restriction or ban is called an enforcement action, and its two event types are `user_profile.enforcement_action_opened` and `user_profile.enforcement_action_resolved`. Delivery for both isn't live. Registering an endpoint for them is allowed and you can build a handler in advance, but Anthropic doesn't send them.

The pair is also not symmetric by design. An action ends in one of three ways: Anthropic resolves it, its `expires_at` time passes, or the profile is deleted. The first two are the triggers for the resolved event. Deleting a profile ends its open actions with no `user_profile.enforcement_action_resolved` event, so a handler shouldn't expect every opened event to be followed by a resolved one.